# Feasibility estimate: can three agents be merged into one?

A team running Claude Managed Agents (beta) has separate agents for billing, shipping and returns questions, and wants a single definition. Merging happens on the agent, since `model`, `system`, `tools`, `mcp_servers` and `skills` are top-level fields of the CreateAgent body. Sessions then point at the result with their required `agent` field and a required `environment_id` such as `"env_abc123"`.

The team added up what the three illustrative agents hold and compared the totals with the limits.

| Field | Combined total | Limit | Fits? |
| --- | --- | --- | --- |
| `system` (optional) | 88,000 characters | 100,000 characters | Yes |
| `description` (optional) | 2,600 characters | 2048 characters | No |
| `name` (required) | 24 characters | 1-256 characters | Yes |
| `tools` | 41 entries | 256 | Yes |
| `skills` | 130 entries | 500 | Yes |
| `mcp_servers` | 18 entries | 20 | Yes, with a caveat |
| `metadata` | 21 pairs | 16 pairs | No |

Three jobs follow from the table. The description has to lose at least 552 characters. Five metadata pairs must go, and those that remain need keys of at most 64 characters and values of at most 512.

The caveat concerns MCP server names, which must be unique within an agent. Two of the original agents each declared this entry:

```json
{ "type": "url", "name": "github", "url": "https://api.githubcopilot.com/mcp/" }
```

Concatenating the arrays would repeat the name `github`. Keeping one copy resolves the clash and brings the count to 17, leaving room for three more servers. The system prompt has 12,000 characters of headroom.